**Can I work out our current organization settings by replaying settings events from the Compliance API Activity Feed?**

Replaying can give the wrong answer. Activities such as `claude_organization_settings_updated` are written when someone saves a change to a setting. If Anthropic changes a setting's default, the feed records no activity at all, so a state rebuilt from events wouldn't reflect that change.

To learn the value a setting has right now, call the Get effective organization settings endpoint. The Activity Feed remains the place to see the changes that people saved, along with the actor and time of each.